**Exercises with solutions: shaping output from Claude Opus 5.6 on the Claude API**

**1. A 160-character cap is strict, and replies sometimes run a little over. What helps?**
Add system prompt text telling Claude Opus 5.6 to aim for about 70% of any maximum, since its replies turn out longer than it estimates. Use this only for strict limits. In Anthropic's testing, nearly all replies complied and most finished about 20 percent short.

**2. With Anthropic's sample word-limit text in place, when does 70% not apply?**
Edits of the user's own text and pieces for a form or application should sit just under the limit. Safety information outranks the limit, so a reply can exceed it. A limit attached to one request ends with that reply. A conversation-wide limit lasts until the user asks for something longer.

**3. A 3D scene looks plain. Where does the fix go, and what does it cost?**
Claude Opus 5.6 keeps visual work simple by default. Put "Make visuals look better." in the `user` message requesting the scene. It improved most visuals, especially illustrations and graphics, but used about 15–40 percent more output tokens and made requests considerably slower.

**4. A roadmap estimate seems wrong for a human team. Why?**
Claude Opus 5.6 estimates single tasks or roadmaps without special prompting, but roughly, and usually as if it does the work. State in the prompt that people will do it.

**5. A code block appears stranded below its bullet. What happened?**
Claude Opus 5.6 didn't indent it, so the list split, which was most common in tool-written messages in Anthropic's testing. A system prompt line asking it to indent quotes and code blocks under their bullets, keeping one list, ended the splitting.